A member of a Claude Enterprise organization who moved from Claude Sonnet 4.6 to Claude Opus 4.7 in one conversation will see the next ones open on Opus 4.7, even though the admin picked Sonnet 4.6 for everyone. This is the standard behavior of the organization default model: members stay free to switch, and their most recent pick carries forward. It holds until the admin changes the default, which overwrites the pick. Turning on "Always start with the default model and effort level" changes this, so the next chat would begin on Sonnet 4.6.